**The Lifecycle of a Zoom Video SDK Integration in Unity**

The Zoom plugin is a Claude plugin for planning, building and debugging Zoom integrations. It lives in the partner-built section of the anthropics/knowledge-work-plugins GitHub repository. Its Video SDK skill includes a document titled Unity Lifecycle Workflow, which describes how a Unity app that uses the Zoom Video SDK moves from startup to shutdown.

The document divides that lifecycle into eight stages, each leading to the next:

1. Get a token from the backend.
2. Initialize the Unity wrapper.
3. Bind SDK events.
4. Join the session.
5. Map state to the Unity scene/UI.
6. Handle media and participant updates.
7. Leave the session.
8. Dispose of the wrapper and resources.

"Wrapper" here means the SDK wrapper that the Unity app initializes and whose APIs it calls to control local media.

The lifecycle opens with the token. The Unity app requests it from the backend before anything else happens, so the request comes ahead of both wrapper initialization and the join.

Cleanup closes the lifecycle. The wrapper and its resources are disposed of cleanly, and the document names two occasions for this: leaving the session and switching scenes. The eight-stage list shows disposal directly after the leave stage, while the document's numbered operational sequence adds the scene switch as a second occasion, in the words "Cleanly dispose resources on leave or scene switch."